**Approving an action in one channel only**

When only one Slack channel should have an action pre-approved for Claude Tag, the approval belongs on that channel's scope. Setting it higher, on the workspace or the organization-wide **Slack** page, would pass it down to every channel underneath. The channel also keeps whatever it inherits from those levels, since its own entries extend the inherited set and can't substitute for it. This stacking, which mirrors custom instructions, is how auto mode allow rules are inherited.